Logs from an MCP tunnel in Claude Enterprise can contain sensitive data, so reading through the lines comes first when troubleshooting has failed and you want help. Once they're reviewed, gather them with the failure time, the tunnel's domain and ID, and the `doctor` output from the tunnel client. The whole set goes to your Anthropic account team.